**Q: Bold was easy enough in our Zoom meeting bot on Windows, but now the team wants colored text, bigger fonts, headings and clickable links in chat. Do those calls look the same?**

They add one argument. On the Zoom Windows Meeting SDK's message builder, `IChatMsgInfoBuilder`, these methods take an attributes value first and the range after it. The chat example in the partner-built Zoom plugin (Anthropic's knowledge-work-plugins repository) lists five:

- `SetFontColor(FontColorAttrs, start, end)` sets font color.
- `SetBackgroundColor(BackgroundColorAttrs, start, end)` sets background color.
- `SetFontSize(FontSizeAttrs, start, end)` sets font size.
- `SetInsertLink(InsertLinkAttrs, start, end)` inserts a hyperlink.
- `SetParagraph(ParagraphAttrs, start, end)` sets a paragraph style: H1, H2 or H3.

The example's link code fills in the URL before applying it:

```cpp
InsertLinkAttrs linkAttrs;
linkAttrs.insertLinkUrl = L"https://zoom.us";
builder->SetInsertLink(linkAttrs, 10, 22);
```